**Q: We have a Claude Console organization for our API usage, so I assume we can call the Plugins API to upload plugins too. Right?**

No. The Claude Plugins API is not available to Claude Platform (Claude Console) organizations. It is offered to Claude Enterprise organizations only, and that restriction covers Create Plugin (`POST /v1/organizations/plugins`), the endpoint that uploads a new organization-owned Plugin and its first version.

There is a second exclusion to check: organizations with HIPAA readiness enabled cannot use the Plugins API either. An eligible organization is therefore a Claude Enterprise organization that does not have HIPAA readiness enabled. Calls to Create Plugin from such an organization authenticate with an Admin API key that has the `write:plugins` scope.